The Commit Commands plugin, available in the Claude marketplace, supplies three slash commands:

```
/commit
/commit-push-pr
/clean_gone
```

The first stages changes and commits them with an AI-generated message, the second commits, pushes to a feature branch and opens a pull request, and the third deletes local branches that no longer exist on the remote repository.